Swapping in a new credential for a running tunnel depends on how the stack was installed. This applies to Claude Platform MCP tunnels (research preview) on Docker Compose. Installs with programmatic access ask the setup component for the new token, so the step is a higher `--token-version` followed by another setup run. Manual installs have no `setup` service and use the Claude Console's **Rotate token** button on the tunnel detail page; the old token becomes invalid at the click. In both cases, work from the `mcp-tunnel/` directory, put the new token in `TUNNEL_TOKEN`, and run `docker compose up -d cloudflared`.